**My web page calls the Claude API straight from the browser and gets a 401 saying "CORS requests are not allowed for this Organization". I've regenerated my key twice. Which header do I need to change?**

None, and a third key won't help either. Despite the 401 status, a message beginning `CORS requests are not allowed for this Organization` has nothing to do with your credential. Browsers add an `Origin` header to the request, and a setting on your organization or workspace blocks requests that come directly from a browser.

There is no edit to the browser-side request that gets past this block. Move the call to your own back end: have the page talk to your server, and let that server send the request to the Claude API.